Space is the default key for activating voice input in Claude Code, and it could be swapped for another key starting with version 2.1.71 (March 7, 2026). A modifier-plus-letter combo like `meta+k` is an option that does not get in the way of typed text. The change is made in `keybindings.json`, under the keybinding named `voice:pushToTalk`.